Yuki's research group still works on Claude Sonnet 4.5 through Claude Desktop on third-party inference (3P) with Amazon Bedrock. She has heard that the provider now vets shell commands and asks whether her own tool rules still matter.

For her model they decide everything. In Claude Desktop 19.39161.1 or later, Claude tab sessions in **Manual** mode ask the inference provider to review shell commands, but earlier models are an exception. On the Claude 3 models (3.5 and 3.7 included), Claude Opus 4 and 4.1, and Claude Sonnet 4 and 4.5, Claude's main conversation doesn't request the review and sends no session details for it. The `builtinToolPolicy` configuration key therefore rules on every command, so that policy is the control Yuki should check for her group's Claude Sonnet 4.5 sessions.